The call `messages.Add(new SystemMessageParam { ... })` is the last step before the second request when Anthropic's C# SDK adds a system instruction mid-conversation on the Claude API. The list already holds Claude's earlier reply and a new user message, so the instruction lands right after that user message. Both requests pass an identical `System` string.

```csharp
AnthropicClient client = new();
List<MessageParam> messages = [new UserMessageParam { Content = "Review process() in utils.py." }];
var first = await client.Messages.Create(new MessageCreateParams
{
    Model = "claude-opus-5-6", MaxTokens = 1024, System = "You are a code reviewer.", Messages = messages,
});

messages.Add(new AssistantMessageParam { Content = first.Content.Select(b => new ContentBlockParam(b.Json)).ToList() });
messages.Add(new UserMessageParam { Content = "Now review the calling code." });
messages.Add(new SystemMessageParam { Content = "From now on, include type annotations." });

var second = await client.Messages.Create(new MessageCreateParams
{
    Model = "claude-opus-5-6", MaxTokens = 1024, System = "You are a code reviewer.", Messages = messages,
});
```